An accepted request doesn't prove that a customer's own bucket and key were used under Enterprise Frontier Safeguards on Claude Platform. The customer's data can instead fall under another workspace's key, bucket, and retention settings. That outcome occurs when the company serving the customer sends their requests through an unlinked workspace, which takes the requests but applies its own configuration to the data.